**Q: `stop_reason` is `"tool_use"`, there's a web fetch call in the response, and no fetched content. Failed fetch?**

Check whether the same group of parallel tool calls also includes one of your client tools, the ones your application runs itself. If so, the fetch has not failed. It has not started yet.

In the Claude Messages API, web fetch is a server tool that the API normally runs within the request. When it shares a parallel group with a client tool, the API returns early with `stop_reason: "tool_use"` so you can do your part. Run your client tools and send back their `tool_result` blocks, and the API then runs the pending fetch. You do not retrieve the URL yourself or write a `tool_result` for web fetch.